Taking a chat or task out of its project restarts the retention clock in Claude Desktop on third-party (3P). The retention period is the number of idle days, set with `chatSessionRetentionDays` for chats or `taskSessionRetentionDays` for tasks, after which the app deletes a session automatically. A new period starts for the chat or task when the user removes it from the project, and also when the user deletes the project.